A real-estate listing writer has an open ticket to move its Python client for Claude to version 1. When a developer picks it up, she finds that a teammate already updated the requirement, although several rarely run scripts still contain old-style calls.

A project already on the `anthropic` Python SDK 1.x needs no dependency bump. The 0.x to 1.x upgrade then reduces to a cleanup of call sites, meaning the places in the code that use the SDK.

She confirms the state by reading the declared `anthropic` requirement and printing the installed version:

```bash
python -c "import anthropic; print(anthropic.__version__)"
```

With 1.x confirmed, she leaves the pin alone and searches for leftovers such as `completions.create` and `LegacyAPIResponse`. Output from `pyright` or `mypy` cross-checks her list.